Writing Mintlify pages correctly depends on knowing the syntax of each component and the options available in the configuration. Claude gets both from built-in reference knowledge that ships with the Mintlify plugin. The plugin's marketplace listing on claude.com says this reference spans every component, every navigation pattern and every configuration setting on the Mintlify platform.